A workflow in Tribe AI's Brand Voice plugin for Claude Cowork can begin in two ways. A user can start it explicitly with a command such as `/brand-voice:discover-brand`, or it can activate automatically from the user's intent. The components that activate this way, supply domain knowledge and orchestrate the workflow are the plugin's skills. The heavy autonomous tasks, namely platform searches, document analysis, transcript parsing, content generation and quality validation, go to its agents.